**One of the reference files in my Agent Skill is a few hundred lines of API docs. Anything I should do so Claude knows what's further down?**

Add a table of contents at the top. The guideline applies to any Skill reference file longer than 100 lines. Claude might preview a file with a partial read, and a contents list at the start shows it the full scope of the available information even then:

```markdown
# API Reference

## Contents
- Authentication and setup
- Core methods (create, read, update, delete)
- Advanced features (batch operations, webhooks)
- Error handling patterns
- Code examples

## Authentication and setup
...

## Core methods
...
```

After seeing the list, Claude can either read the whole file or jump to the specific sections that the task requires.